**Some PDFs in my archive ask for a password when opened. Can I send those to Claude through the Messages API, or do files need some special format?**

No special format is needed, since Claude's PDF support works with any standard PDF. The password is the problem: the format requirement is a standard PDF with no passwords and no encryption. The protected files in your archive therefore don't qualify as they are, and you would need unprotected, unencrypted versions to send them in a `document` content block. The rest of the archive can go through, provided each request stays within the limits: 128 MB on the first-party Claude API (other platforms vary) and 600 pages, or 100 pages when the request's context window is under 1M tokens.